**Q: I assume I'll have to paste the tunnel token into the chat so that `/create-docker-mcp-tunnel` can configure things. Is that right?**

No. In the mcp-tunnels plugin's `/create-docker-mcp-tunnel` flow, the tunnel token stays out of the chat and goes into a locked-down, gitignored `.env` file. Your hands-on work consists of two steps in the Claude Console. First, you create the tunnel there and copy its domain. Later, once the command has generated the certificates, you upload `ca.crt` to register the CA (certificate authority). After that upload, the tunnel goes Active. The command handles the remaining steps of the setup for you.